**Q: We're moving to Claude Platform on AWS and one Claude API endpoint we call has no matching IAM action. Can we get around that with full access?**

No. Claude Platform on AWS serves only the routes that are mapped to an IAM action in the `aws-external-anthropic` namespace, such as `POST /v1/messages` to `CreateInference`. A public Claude API route with no entry in that route-to-action mapping is unavailable on this platform, and the gateway denies requests to it.

A broader policy doesn't help, even `AnthropicFullAccess` (`aws-external-anthropic:*`), because the route itself isn't offered there. Check each endpoint your code uses for a mapped action before you migrate.